**Question:** When should I move past a plain RAG setup for querying a legal document collection with Claude? I don't want to overbuild.

**Answer:** Two situations are the signal: your documents are large, or precise information retrieval is crucial. Retrieval-augmented generation (RAG) is the usual way to search a collection with an LLM, but in those two scenarios a basic RAG approach might be insufficient. That is when to consider summary indexed documents, an advanced form of RAG in which Claude writes a concise summary of each document and then ranks each summary's relevance to the query. The Claude Cookbook summarization recipe includes a code-based example of it.